The Legistry connector for Claude has one stated prerequisite: the user needs an account with Legistry that contains at least one company. The listing in the Claude marketplace puts it in German as "Voraussetzung ist ein Konto bei Legistry mit mindestens einer Gesellschaft." The connector works with the data of the user's GmbH or UG held in Legistry.